**Turn two of my support bot's Claude message thread fails with a 400. I'm sending the same Python call as turn one, system prompt and all, just with a continue flag. What's wrong?**

The system prompt is the likely cause. On a message thread (beta) continue request, sending `system` or `tools`, even as `null`, returns a 400. The server already holds the conversation, so you send only the messages added since the previous reply and point at that reply's `id`:

```python
reply = client.beta.messages.create(
    model="claude-opus-5-6", max_tokens=16000, cache_control={"type": "ephemeral"},
    messages=new_messages,
    thread={"type": "continue", "previous_message_id": previous_id},
    betas=["message-threads-2026-08-12"],
)
```

Set `previous_id` to the latest reply's `id`. Each `id` can be continued only once, so update it after every successful turn.